Allowing by IP address is the method that self-hosted Claude Managed Agents offers for a private Model Context Protocol (MCP) server in two cases: its address falls outside `10.0.0.0/8`, `172.16.0.0/12`, and `192.168.0.0/16`, or you don't control its DNS records. Add the address to `mcp.allowed_hostnames`, apply the change, and put the address in the agent's MCP server URL. The MCP server's certificate must include that address. Your other allowed MCP servers can redirect requests to a listed address, so add it only if you trust them.